`egress.mode`, the sandbox network setting in `cma-values.yaml` for self-hosted Claude Managed Agents on Kubernetes, should be the narrowest mode in which your agents' commands work. A prompt injection can make an agent send data to any address its sandbox can reach. Use `closed` if commands need no network; `pip install` and `curl` to a website fail there. Use `gateway` if commands need only certain hosts. Reserve `publicInternet` for commands that need the whole internet, run by agents that handle neither sensitive data nor untrusted content.